**Listing old sessions gives me titles and dates, but how do I pull up what was actually said in one?**

Use `getSessionMessages()` from the TypeScript Agent SDK (`@anthropic-ai/claude-agent-sdk`). It reads the user and assistant messages from a past session's transcript:

```typescript
function getSessionMessages(
  sessionId: string,
  options?: GetSessionMessagesOptions
): Promise<SessionMessage[]>;
```

The first argument is required and is the UUID of the session you want to read. If you don't have that ID yet, call `listSessions()`, which returns metadata for past sessions, and take the `sessionId` from the entry you're interested in. The second argument is optional. The promise resolves to an array of `SessionMessage` objects, each representing one message from the transcript.